**Putting an agent's tools under infrastructure code**

A logistics company's platform team manages its resources in Terraform, but its nightly report agent is still created by a one-off script. An engineer wants to move the definition over and isn't sure how the tool settings translate to HCL.

For Claude Managed Agents (beta), the Terraform provider has an `anthropic_beta_agent` resource, and the built-in toolset goes in its `tools` argument. The shape differs from the JSON form. The toolset is keyed by its name, `agent_toolset_20260401`, and each tool in `configs` is keyed by its own name:

```hcl
tools = [
  {
    agent_toolset_20260401 = {
      default_config = { enabled = false }
      configs = [
        { bash = { enabled = true } },
      ]
    }
  },
]
```

Here `default_config` turns every built-in tool off as the baseline, and the `bash` entry overrides it so that the report agent can run shell commands.